A Claude Code self-hosted runner fetches feature flags from `api.anthropic.com` and proves its identity with the environment secret instead of an interactive OAuth sign-in. An operator in the Team and Enterprise public beta who is adapting an older enterprise network checklist can therefore leave several entries out of the rules for runner and session traffic, since the runner never contacts them. Those entries are `claude.ai`, `platform.claude.com`, `*.sentry.io` and `statsig.anthropic.com`.